Priya maintains a payments service on a remote build machine that she reaches over SSH and keeps open in tmux. She has several Claude Code tasks running there. When one of them has a pull request, she wants to click through to it rather than look it up by hand.

Agent view in Claude Code fits this setup. It is the research-preview screen, opened with `claude agents`, that lists background sessions as rows, and a row can carry a pull request badge. Claude Code v2.1.217 began rendering that badge as a hyperlink even when it can't detect hyperlink support in the terminal, for example over SSH or tmux. Earlier releases showed plain text whenever support wasn't detected, so Priya needs v2.1.217 or later. If she prefers the badge without a link, setting `FORCE_HYPERLINK=0` renders it as plain text.